# Configuration review: a proof-of-concept draft for Claude Desktop on 3P with Google Cloud's Agent Platform

A colleague submitted these notes for a single-team pilot:

| Item | Draft |
| - | - |
| `inferenceVertexCredentialsFile` | `vertex-sa.json` |
| `inferenceModels` | not set |
| Delivery | bootstrap server |
| Backup plan | remove the credentials key if it causes trouble |

**Comment 1: the path is incomplete.** `inferenceVertexCredentialsFile` (string, since 1.2581.0) takes the full path to a service-account JSON file. Replace the bare file name with something like `/Users/dana/keys/vertex-sa.json`.

**Comment 2: the model list is required.** A deployment on Agent Platform must also set `inferenceModels` to a list of publisher model IDs. `claude-sonnet-5` is one example of such an ID.

**Comment 3: expect an approval step.** The credentials key is consent-required. Delivered by a bootstrap server, the value applies only once the user approves it. The exception is a server whose address came from machine-scoped device management, and `trustBootstrapDelivery` overrides the default behavior. Setting the value through an MDM profile, the local configuration file or the Enterprise Admin Console avoids approval altogether.

**Comment 4: know what the backup plan does.** The draft has no OAuth client keys, no Workforce Identity keys and no `inferenceCredentialHelper`. Removing the credentials key therefore leaves Google's client library to search for Application Default Credentials on each device: `~/.config/gcloud/application_default_credentials.json`, followed by the metadata server of the environment.

**Comment 5: scope.** A service-account key is a long-lived secret distributed to every device. It is the simplest start, but it is not recommended for a broad rollout.